**Does the 404 from the Claude Academy enrollments endpoint say which problem I've hit? I'd like my tool to print a useful hint.**

It doesn't. `GET /v1/organizations/academy/enrollments` in the Admin API has two causes for a 404, and the two errors are the same, so your hint should name both.

One cause is a key for a parent organization, which can't list Claude Academy enrollments. That one is fixable: use a key created in claude.ai in the organization whose enrollments you want. The other cause is that the organization has HIPAA readiness enabled, in which case the endpoint isn't available to it and there is no solution. Have the tool tell its user to confirm where the key was created and whether HIPAA readiness is on.